An analytics startup turns plain-English questions into database queries through the Claude API. For tangled questions with several joins, the developer wants Claude Opus 4.8 to reason before writing the query, and assumed that would happen by default. It never does.

On Claude Opus 4.8, thinking is off unless the request explicitly turns it on. The feature is called adaptive thinking, and this setting enables it:

```text
thinking: {type: "adaptive"}
```

A request that omits the setting runs without thinking. Once it is present, the triggering behavior is steerable through the prompt. If Claude Opus 4.8 thinks more often than the product needs, the developer can add guidance saying when thinking is worthwhile, such as problems that require multistep reasoning. Any prompt change of that kind should be measured for its effect on performance.